Two obstacles stand between developers and good prompts, in Anthropic's view: best practices take time to put in place, and they often differ across model providers. Anthropic holds that this matters because prompt quality significantly affects how well a model responds to a task. That reasoning, given in October 2024, is why Anthropic offered automatic prompt refinement by Claude in the Anthropic Console through the prompt improver.